**Our Compliance API poller has logged no errors for months, with windows ending a few seconds before "now". Safe to assume nothing is missing?**

No, because this loss produces no error. Activity Feed entries become queryable within 1 minute of occurring. With `created_at.lt`, the window's upper bound, only seconds in the past, a window can close before a recent activity is indexed. The next window's lower bound, `created_at.gte`, then moves past that activity, and no later window returns it. The drop is silent and permanent.

Set `created_at.lt` at least 1 minute back, and treat that figure as the documented indexing lag rather than a soft recommendation. Security posture activities can take longer than 1 minute to become queryable.